Farid wants to ban one GitHub plugin catalog from Claude Code at his hardware company. He has started listing every spelling he can think of: the SSH form, the web form, with and without `.git`, and each branch.

That list is unnecessary, because the managed setting `blockedMarketplaces` matches more widely than the `strictKnownMarketplaces` allowlist. One entry is enough:

```json
{
  "blockedMarketplaces": [
    { "source": "github", "repo": "untrusted-org/plugins" }
  ]
}
```

The `git@` and `https://` forms, `.git` suffixes, and trailing slashes of one `github.com` repository all match the same entry. A `github` entry also blocks the equivalent `git` URL, and a `git` entry blocks the equivalent `github` source. An entry without `ref` or `path` blocks every ref and path of the repositories it matches. If Farid later uses an `owner/*` entry, the owner comparison is case-insensitive.